`GetVault` (`aws-external-anthropic:GetVault`) is the AWS IAM action on Claude Platform on AWS for reading a vault and the credentials in it. Three routes fall under it:

```text
GET /v1/vaults/{id}
GET /v1/vaults/{id}/credentials
GET /v1/vaults/{id}/credentials/{id}
```

Access through `GetVault` does not expose credential secrets. The secret fields of a vault credential are write-only, and these routes never return them.